Parsed `model` and `inference_geo` fields let an analyst tie Claude costs to a particular model and inference geography. They show up in a cost response when the request groups by `description`, using `group_by[]=description`. Someone who only needs totals per workspace uses the second available grouping, `group_by[]=workspace_id`. Those are the grouping options of `/v1/organizations/cost_report`, the Cost API endpoint in Claude Platform's legacy Usage and Cost API, which is supported for Claude Console organizations.